The offset self-check in the Claude for Manufacturing onboarding time interview converts two systems' timestamps for one event into a single zone and reports the skew between them. A skew measured in minutes, not hours, is read as genuine clock drift on a machine or server. The plugin's `time-config.md` file calls this a real finding and says to report it to the plant's IT.